**Q: My cofounder insists the only way out of the Scale stage in Anthropic's Founder's Playbook is going public or getting bought. True?**

That leaves out one of the options. Anthropic's guide "The Founder's Playbook: Building an AI-Native Startup" says the Scale-stage exit threshold typically takes one of three forms. IPO-readiness, meaning readiness for an initial public offering, is one, and acquisition is another. The form your cofounder missed is sustainable profitability at a scale that no longer requires external capital. Whichever form applies, the guide holds all three to the same requirements: growth that is systematic and auditable, a product moat (a defensible advantage) that stands up under scrutiny, and an organization that is operationally mature and sustainable.